**Protecting an MCP schema validator from CPU exhaustion**

A malicious Model Context Protocol (MCP) tool definition can tie up a validator's CPU with a schema that is costly to evaluate. Limiting how deep a schema may nest, how many subschemas it may hold in total, or how long a single validation may run are suggested ways to stop this denial of service. The cost comes from pathological mixes of `$defs` and the JSON Schema composition keywords `anyOf`, `oneOf`, `allOf` and `if`/`then`/`else`. SEP-2106 (created 2026-01-06, Final) makes such bounds a SHOULD for implementations.